**Q: My understanding is that a government team can call the Claude API on AWS GovCloud or Google Cloud and stay in a FedRAMP environment. Have I got that right?**

Yes. For government use, Anthropic lists the Claude API as available on AWS GovCloud and on Google Cloud, with authorizations up to FedRAMP High. More specifically, it can be used through Amazon Bedrock in AWS GovCloud (FedRAMP High) and through Google Vertex with Assured Workloads (FedRAMP High). One caution applies: Anthropic's Claude for government page says the Claude API from Anthropic itself, including Claude Platform on AWS, is not FedRAMP authorized today. When a FedRAMP environment is needed, Anthropic says to use Bedrock or Vertex.